**Restyling a flowchart with Claude**

Claude can adjust the visual style of a flowchart on request. It can reorganize the flow direction, and it can apply a color coding system that separates different owners or stages. One follow-up prompt can ask for both changes:

"Can you reorganize this to flow left-to-right instead of top-to-bottom? Also use colors to distinguish different team owners—sales in blue, customer success in green, implementation in orange."